**Q: When I type into an exercise on a Claude Academy card in chat, does Claude see it? What does the card send on its own?**

What you type in an exercise isn't saved, and the card (the Claude Academy connector's interactive view) doesn't send it to the connector or to Claude. The card does call the connector itself with the page's path and which images or exercise code it needs, and those calls are logged the same way as tool calls. When you open a lesson from inside the card, it tells Claude which lesson is open; sometimes picking a lesson instead writes a message from you asking Claude to teach it. In some apps, your browser loads the card's images and fonts directly from academy.claude.com.